The Verisk XactRestore listing in the Claude marketplace states a goal for the plugin, which connects Claude to Verisk's XactRestore. It says the plugin is meant to make estimating faster, more intuitive and easier to review. The outcome it hopes for, in its own words, is that "teams spend less time wrestling with software and more time helping homeowners."